The `review-plan` skill, included in the Eksplane plugin on the Claude marketplace, reviews an Eksplane Terraform plan before it is applied. It looks at what the plan destroys or replaces, why it does so, and what that does to workloads and data. One situation it is meant for is when someone shares a terraform plan.